**Do permission results only appear on tool events when the `auto` policy is on? We use the fixed policies everywhere.**

They appear under any permission policy. In Claude Managed Agents, the outcome of the permission check is reported in a field named `evaluated_permission`, whose value is `"allow"`, `"ask"` or `"deny"`. Three event types carry it:

- `agent.tool_use`, for the built-in tools
- `agent.mcp_tool_use`, for tools on connected MCP servers
- `agent.custom_tool_use`, for tools that your application runs

So sessions that use `always_allow` or `always_ask` report the field just as `auto` sessions do. One exception matters for your parser: `evaluated_permission` is absent on some `agent.custom_tool_use` events, so don't declare it as required for that event type.